**Claude Tag returns `bundle_on_call` or `bundle_attachment_not_supported`**

*I thought a key with `write:claude_tag` could change any bundle we have. Most work, but I get these two codes on a couple. Do I need another scope?*

These codes don't point to a scope problem, which the Claude Tag API reports as `api_key_scope_missing`. When `error.details.error_code` holds `bundle_on_call` or `bundle_attachment_not_supported`, change that bundle in claude.ai instead of through the API.

A bundle holds what Claude needs, such as credentials and domain entries, and you attach it to Slack channels or workspaces. The API, in beta for organizations on a Claude Enterprise plan, can create and change bundles, but a bundle that returns either of these codes is one to handle in claude.ai.